A logistics startup's engineering lead, Hana, has a prototype that turns dispatchers' questions into database queries, but she has no plan for what to improve first or how to check progress.

The Claude Cookbook guide "Text to SQL with Claude" (published September 23, 2024) gives her an order to follow. Text to SQL is the task of turning natural language questions into SQL, and the guide builds its Python system in stages:

1. Set up a test SQLite database.
2. Create a basic Text to SQL prompt.
3. Improve the prompt with examples.
4. Use chain-of-thought prompting.
5. Implement RAG (Retrieval Augmented Generation) for complex database schemas.
6. Implement query self-improvement.
7. Run evaluations.

It closes with further exploration and next steps. The model configured in its setup is `claude-sonnet-5-5`.